**Q: Claude Code shows a `SendMessage` result starting with `Not delivered: this session keeps answering other sessions`. What does that mean, and how do I fix it?**

Sending has paused after a long exchange. `SendMessage` is the tool Claude uses for cross-session messaging, which delivers text from one Claude Code session to another, and sending from a session can pause after many replies.

To resume, type a prompt in the session that shows this result, which is the sending session. Don't confuse it with a result that begins `Not sent`. That one appears when the target is a cloud or other-machine session listed as `can't receive cross-session messages`, and in that case the message doesn't leave your machine.